**Reusing an uploaded PDF with Claude under HIPAA readiness**

*We upload documents once to `/v1/files` and use them again later. PDF support is HIPAA eligible, so that workflow qualifies, correct?*

No. HIPAA eligibility for PDF support on the Claude API applies to PDFs sent inline through the Messages API (`/v1/messages`). It doesn't extend to PDFs supplied through the Files API.

Sent inline, a PDF uses a feature that is eligible for both zero data retention (ZDR) and HIPAA readiness. The Files API is eligible for neither, and it retains files until they are explicitly deleted or reach their configured expiration. To process a PDF under HIPAA readiness, include it in the Messages request itself. Don't rely on the API to block the Files API route for you.